**Segmentation fault in the Zoom RTMS SDK**

A segmentation fault in an app using the Zoom RTMS SDK is attributed, in the RTMS troubleshooting guide of the Zoom plugin in Anthropic's knowledge-work-plugins repository, to a Node.js version below 20.3.0. The guide's fix checks the version, upgrades Node.js with nvm, clears the npm cache, deletes `node_modules` and `package-lock.json`, and reinstalls:

```bash
# Check version
node --version

# Upgrade with nvm
nvm install 24
nvm use 24

# Clear cache and reinstall
npm cache clean --force
rm -rf node_modules package-lock.json
npm install
```